**Decision Guide: Classifying a Zoom Meeting SDK Failure on Android**

The Android lifecycle guide in the Zoom plugin for Claude (a partner-built plugin in Anthropic's knowledge-work-plugins repository) sorts Meeting SDK failures into four groups, which it calls failure domains. Each domain comes with three things to examine. The questions below help place a problem in one of them.

**Is the trouble in bringing the SDK up?** That is an initialization error. The guide lists SDK state, app config and package conflicts under this domain.

**Is the trouble with the credentials that the app presents?** That is an auth/signature mismatch. Look for an expired token, a role mismatch or a malformed payload.

**Is the trouble with the details of the meeting being requested?** That is a join/start parameter mismatch. The values to compare are the meeting number, the passcode and the meeting type.

**Is the trouble with the device or its media?** That is a device/media state mismatch. Check the permissions, the audio route and whether the camera is available.

Two of these domains both concern values that the app supplies, so it helps to keep them apart. A token, a role and a payload belong with auth and signature, while a meeting number, a passcode and a meeting type belong with the join/start parameters. A wrong passcode is therefore classed by the Zoom plugin as a parameter mismatch, and an expired token as an auth/signature mismatch.